**Is there an industry baseline for cache hit share in agent loops, and does my small chatbot count in it?**

Anthropic published one from aggregated first-party Claude API usage over the 14 days ending August 23, 2026. Across 303,003 organization-days (one organization's usage on one day) from 106,487 organizations, prompt cache reads made up 84.2% of all input tokens at the median and 91.7% at the upper quartile.

A chatbot without tools falls outside it. An organization-day qualified as an agent loop only if caching was used, its requests carried tool definitions and tool results, its prompts held 9 or more prior tool calls on average, and it made at least 10 such requests. Only the direct API product was counted.